Dmitri, a freelance developer, has a finished task in a Claude Code cloud session, but his window shows only the conversation. A colleague told him that line counts and a pull request button should be next to the chat, and he can't find either.

Both live on the **Changes** card, and the panel that holds it is hidden. Dmitri can bring it back from the session's title bar by clicking **Activity panel** or **Show session rail**.

If the title bar has neither of those buttons, the route goes through a menu:

1. Open the title bar's **⋯** menu.
2. Select **View options**, or **More > View options**.
3. Select **Show session rail**.

With the panel visible, the **Changes** card shows the lines added and removed once Claude has pushed to a branch, and Dmitri can create a pull request from it.